Claude Duet transcripts, returned in beta by the Compliance API remote session endpoints for Claude Enterprise, omit some content. The omissions include Claude's side of voice calls; memory, internal tools, and many other tools' inputs and results; and helpline and election information banners. When a session was moved from another product, Claude's earlier turns are left out as well. These items are examples of what is excluded, not a complete list.